**`type: "github_repository"` in the Ruby SDK (Claude Managed Agents)**

The string `"github_repository"` is the `type` value that marks a session resource as a GitHub repository in Claude Managed Agents. A session resource is something mounted into a session, such as a file or a repository. In Ruby, the hash with this type goes into the `resources:` array of `client.beta.sessions.create`, a call in the SDK's `beta` namespace. The `agent` and `environment` objects must already exist.

```ruby
session = client.beta.sessions.create(
  agent: agent.id,
  environment_id: environment.id,
  async_tools: {type: "enabled"},
  vault_ids: [vault.id],
  resources: [
    {
      type: "github_repository",
      url: "https://github.com/org/repo",
      mount_path: "/workspace/repo",
      authorization_token: "ghp_your_github_token"
    }
  ]
)
```